Priya built a help bot that looks up passages in her company's manuals and has Claude answer from them. She checks quality by reading a hundred replies every Friday, and she wants a score a script can produce.

The end-to-end evaluation in the Claude Cookbook guide "Retrieval augmented generation" (published July 2, 2024) fits this need. RAG means supplying Claude with material from your own knowledge base. A Claude judge model, Claude 3.5 Sonnet in the recorded run, compares each Generated Answer from the RAG pipeline with a reference Correct Answer. It replies in a fixed shape: reasoning in `<explanation>` tags and a `true` or `false` verdict in `<is_correct>` tags, both inside `<content>` tags.

```xml
<content>
<explanation>The Generated Answer is correct. ...</explanation>
<is_correct>true</is_correct>
</content>
```

Priya writes one reference answer per question, counts the `true` verdicts for accuracy, and reads the explanations attached to `false` ones.